The claude-automation-recommender skill ships inside the Claude Code Setup plugin, located at `plugins/claude-code-setup` in the GitHub repository anthropics/claude-plugins-official. One of the skill's reference files, `references/mcp-servers.md`, catalogs common MCP servers that Claude can recommend for a project. MCP stands for Model Context Protocol, and the file describes these servers as extending Claude's capabilities by connecting it to external tools and services. Because the catalog covers only common servers, it also instructs Claude to run a web search for MCP servers specific to the services and integrations a given codebase uses.